**Questions and answers: expected outputs in an existing Claude eval**

*What are "gold" outputs?*
They are the expected answers stored with each test case in an eval for a Claude-powered application. Reference-match scoring grades the app by how well its output matches them.

*Why does their origin matter?*
Gold that came from a model under comparison changes what the score measures. Reference matching then rewards imitating that model. The concern is greatest in a migration, when the incumbent (the model the app uses today) produced the expected outputs and a candidate model is scored against them.

*Can the origin be worked out by reading the cases?*
It should be asked, never inferred. The app's owner needs to say whether the outputs were human-written, human-verified or model-generated, and to name the model in the last case. The owner also has to confirm whether the inputs still reflect real traffic. Both questions accompany an audit of the cases, the runner and the grader, which comes before any decision about reuse.

*What if the gold did come from a compared model?*
Tell the owner about the bias. Then prefer a rubric judge, which scores an output against stated criteria, or a pairwise judge, which compares two outputs. The alternative is to have a human verify a sample of the expected outputs first.

*Does doubtful grading mean discarding the whole eval?*
No. There are three levels of reuse. An eval that passes the audit and has the owner's confidence is the starting point, grading included. One where "the inputs are fine but the grading is vibes" keeps its inputs and gets new grading. One that earns no trust is demoted to a single source of inputs alongside others.